"Collaborating with AI" is a collection on Claude Academy that teaches the AI Fluency framework for working with AI safely and effectively. The collection opens with a "Start here" group of learning resources, led by "AI Fluency: Framework and foundations", and it also gathers Anthropic Education Reports on how people build collaboration skills, check Claude's work, and use Claude in universities.